One setting is both impossible to leave empty and impossible to clear later for as long as the workspace remains on Enterprise Frontier Safeguards (EFS). Without a bucket in it, saving in the Claude Console fails. For the EFS beta on Claude Models on Google Cloud (Anthropic managed), it should hold the very bucket that you picked under **Sealed Safety Data storage**. That setting is **Safety Case and Transcript storage**.